**Exploring a codebase without writing file tools**

On the raw Messages API, an agent that browses code needs custom file tools and a hand-written `while stop_reason == "tool_use"` loop. The Claude Agent SDK for Python removes that work, as the bug-finding stage of the April 22, 2026 Claude Cookbook vulnerability detection agent shows. That find agent's entire scaffold is three of Claude Code's built-in tools aimed at the directory under review, `TARGET_DIR`. Two arguments to `ClaudeAgentOptions` accomplish it, namely `cwd` and `allowed_tools`:

```python
cwd=str(TARGET_DIR),
allowed_tools=["Read", "Grep", "Glob"],
```